**Years of npm taught me that breaking changes wait for the major number. Does Anthropic's TypeScript SDK follow that strictly?**

Generally, with exceptions. `@anthropic-ai/sdk` follows SemVer (semantic versioning) conventions, and backward compatibility is taken seriously, but three kinds of backward-incompatible change may ship in a minor version:

1. A change that affects only static types and doesn't break runtime behavior.
2. A change to library internals that are technically public but are neither intended nor documented for external use.
3. A change that isn't expected to affect the vast majority of users in practice.

A minor upgrade is therefore not a guarantee of full backward compatibility. A project could see a new type error at compile time, or find that an undocumented internal it depended on has changed.